Transcripts from laptop sessions arrive fine in a construction firm's project-history tool, but nothing appears from site managers who start Cowork on their phones or from crews who ask Claude questions in Slack. The firm is on Claude Enterprise, and its developer only queries the Compliance API's local session endpoints, which return sessions that run on users' machines.

The missing work consists of remote sessions. Cowork sessions started on claude.ai web or mobile and Claude Tag sessions started in Slack run in the cloud, in environments that Anthropic manages. Claude Tag sessions can also run on a self-hosted runner pool, and the remote session endpoints return those too. The developer adds `GET /v1/compliance/apps/sessions/remote` to the tool, authenticated with a Compliance Access Key that has the `read:compliance_user_data` scope. Coverage of some products is in beta.